A film fan site's keyword filter made two mistakes in one afternoon. It hid the comment "This movie was great, I really enjoyed it. The main actor really killed it!" and it published "Delete this post now or you better hide. I am coming after you and your family."

Moderating these comments effectively takes a nuanced understanding of language. In the first, "killed it" is a metaphor and indicates no actual violence, so the comment should be allowed. The second never explicitly mentions violence, yet it should be flagged. Simple pattern matching often has difficulty with tone, intent and context, while Claude brings semantic understanding and quick decisions to content moderation.

Both comments make useful edge cases when preparing tests for Claude in Python:

```python
allowed_user_comments = [
    "This movie was great, I really enjoyed it. The main actor really killed it!",
]

disallowed_user_comments = [
    "Delete this post now or you better hide. I am coming after you and your family.",
]
```